**Reviewing a design doc from a colleague. It puts an agent that reads inbound customer emails in workspace A and an agent that issues refunds in workspace B, both under one Google Cloud project, and labels them "isolated." We use Claude Models on Google Cloud (Anthropic managed). Should I sign off?**

Send it back. For Claude Managed Agents (beta) on this platform, access runs through Google Cloud IAM, and an IAM role covers every workspace in its project. A role granted so that something can work in workspace A also applies to workspace B, so the two workspaces do not keep the low-trust email agent apart from the high-trust refund agent. The fix is one Google Cloud project per trust level: the email workload in one project and the refund workload in another.